**Call delays and rate limit retries**

Call delays are at the server's discretion in a Claude Managed Agents session with async tools (beta). The server can delay a script's call while other calls run or wait on you. It can also delay one while the agent responds, lists the thread's scripts, or ends one of them. At a rate limit on your organization's sessions, the server retries the script's call later, and the thread does nothing else until then.